**I figured the reporting and editing skills in Windsor.ai for E-commerce cover the same platforms. Is that so? I run BigCommerce.**

They differ, and BigCommerce is where they differ. In the Windsor.ai for E-commerce plugin for Claude, the `ecommerce-insights` skill reports, ranks, compares and trends performance across six platforms: Shopify, Amazon Seller Central, WooCommerce, BigCommerce, Klaviyo and Google Merchant Center. The `ecommerce-manage` skill makes confirmed changes, and its description names five platforms: Shopify, Amazon Seller Central, WooCommerce, Klaviyo and Google Merchant Center. BigCommerce appears in the first list and not in the second. Examples of what `ecommerce-manage` does include updating Shopify products and inventory and fulfilling orders.